**What's Promptfoo, and why does it show up in a Claude classification tutorial?**

Promptfoo is an open-source toolkit for evaluating large language models. It automates prompt testing across multiple configurations.

The Claude Cookbook guide "Classification with Claude" brings it in to take evaluation beyond Jupyter notebooks, which suit quick iteration but fall short of what production classification systems need. Its Promptfoo setup tests the three prompt approaches built for an insurance support ticket classifier:

- **Simple:** no retrieved examples and no reasoning step.
- **RAG:** similar labeled tickets retrieved and added as few-shot examples.
- **RAG w/ CoT:** the same retrieval plus chain-of-thought, where Claude reasons step by step before labeling.

The results show how each variant performs across the full test set.